`multiagent`, passed to the Python SDK's `client.beta.agents.create`, turns an agent in Claude Managed Agents (beta) into a coordinator that can delegate. Its `type` is `multiagent_20261001`, and it holds two blocks, `subagents` and `workflows`. When the coordinator should use only agents you have listed and no inline ones, both blocks take an identical form: `type` enabled, a `predefined_agents` list, and `inline_agents` disabled. Below, `reviewer` and `test_writer` are agents created earlier.

```python
multiagent={"type": "multiagent_20261001",
            "subagents": {"type": "enabled", "predefined_agents": [reviewer.id, test_writer.id, {"type": "self"}],
                          "inline_agents": {"type": "disabled"}},
            "workflows": {"type": "enabled", "predefined_agents": [reviewer.id],
                          "inline_agents": {"type": "disabled"}}}
```